**How does GitLab describe its own mission, and who said it?**

Taylor McCaslin, Group Manager of Product, Data Science AI/ML at GitLab, stated it in Anthropic's customer story about GitLab's use of Claude: "Our mission is to enable everyone to contribute to and co-create the software that powers our world." McCaslin added, "That's a major undertaking we do not take lightly." The remark appears where the story explains GitLab's need to balance AI's potential with a privacy-first approach to building AI into its platform.